An IT administrator at a small engineering office has a Python function that looks up a file's text by its ID. She wants Claude to be able to call it through her Model Context Protocol (MCP) server, but she isn't sure where to say what it is called, what it does and which inputs it needs.

In version 1 of the MCP Python SDK, where `mcp` is a `FastMCP` server, the `@mcp.tool` decorator turns the function into a tool. The work is split in two. The decorator carries the tool's `name` and `description`, and the function's parameters become the arguments that the tool requires.

```python
@mcp.tool(
    name="read_doc_contents",
    description="Read the contents of a document and return it as a string."
)
def read_document(
    doc_id: str = Field(description="Id of the document to read")
):
    return docs[doc_id]
```

Here `doc_id` is the one required argument, `Field` is imported from Pydantic, and `docs` is her dictionary of documents.